Tomás is comparing tools for his game studio's engineering group. The studio's GitHub address ends in `.ghe.com`, and he can't tell whether that counts as a self-hosted server or whether Claude can review pull requests there at all.

A `.ghe.com` address belongs to GitHub Enterprise Cloud with data residency. That is a different product from GitHub Enterprise Server (GHES), the self-hosted one. Code Review for Claude Code, which analyzes pull requests and leaves inline comments on issues it finds, supports both.

Although the two GitHub products differ, the setup path is shared: an Owner follows the GitHub Enterprise Server admin setup and enters the `ghe.com` hostname. Tomás also needs a Team or Enterprise plan for Claude, and Code Review isn't available if the organization has zero data retention enabled.